**Q: Claude's tool description already forbids removing its top-level memory folder. Can my handler just trust that?**

Enforce it in code as well. The description of the Claude API memory tool (`memory_20250818`) tells Claude that it cannot delete or rename the `/memories` directory itself, but your application is what executes each request. Refuse a `delete` when `path` is the root, and refuse a `rename` when `old_path` is the root. The `delete` check matters because deleting a directory is recursive. In Python, with `cmd` as the `tool_use` block's `input`:

```python
def targets_root(cmd):
    field = {"delete": "path", "rename": "old_path"}.get(cmd["command"])
    return field is not None and cmd[field].rstrip("/") == "/memories"
```

Run this after resolving paths to canonical form, alongside your traversal checks. Report the refusal in a `tool_result` with `is_error` set to `true`.